`compose` is the directory to look for in the release archive of self-hosted Claude Managed Agents before trying the Docker Compose quickstart. An archive without it contains an earlier release, and the quickstart's commands don't match what that archive holds. Your Anthropic account team can supply the current release. If a deployment is already running on an older release, moving it forward is a separate task, covered by the upgrade procedure for self-hosted Claude Managed Agents.